AI Fluency for Scientists (beta), a Claude Academy course, gives a rule about order of work: when the thinking is the point, do your own thinking first and bring in the AI second. It offers two reasons. A person who thinks first will see things that the AI can't, and will also be better able to judge the answer that the AI gives.